Claude Academy gives users the educational tools they need to learn how to use AI effectively. Anthropic presented it in a post titled "Anthropic's approach to teaching and learning AI," which highlights why the company is launching it. According to Anthropic, the company's own approach to teaching and learning influenced the development of Claude Academy.